Suppose an agent in the Claude Managed Agents beta keeps fetching pages from a site that adds nothing to its task. The developer can shut that domain out for the remaining turns without touching the stored agent. Once the session is `idle`, a `sessions.update()` call sends a complete `agent.tools` array, existing tools and their settings included, because the array overwrites the previous one. The revised web search and web fetch limits go in `blocked_domains`, or in `allowed_domains` to list the reachable domains, and they hold for that session only.